On his first day, Tunde cloned his new team's repository and started Claude. A prompt asked about something that the project wanted to connect, and he declined it to be cautious. Now his teammates can have Claude query the staging logs, while the tools for that are missing from his session.

The connection is a project MCP server, defined for Claude Code in the `.mcp.json` file at the repository root. Adding the server to the project is not enough for its tools to appear. They stay missing when the user has not approved the server, or rejected it when asked, as Tunde did.

The fix is to approve the server. The `/mcp` command shows connected MCP servers and their status, and `/context` includes an MCP tools category where he can check that the tools loaded.